**Q: A Claude skill repeats drafting mistakes I've already fixed. What now?**

Write the feedback back into the skill. John Albert, a business development rep at Anthropic, gives this tip in his August 7, 2026 article about how Anthropic's business development team uses Claude: when you dismiss a hook or correct a draft, have Claude record the reason in the skill so it doesn't make the same mistake again. His team's Salesforce skill works this way. When Albert edits or rejects one of the updates it proposes, the skill records why so that it doesn't repeat the mistake.